An ID shaped like `sesn_abc123` identifies a session in Claude Managed Agents (beta `managed-agents-2026-04-01`). A developer receives it in the `id` field of the response after sending a body such as the one below, whose agent was created earlier. The request that takes this body and starts the session is `POST /v1/sessions`.

```json
{"agent": {"type": "agent", "id": "agent_abc123", "version": 1}, "environment_id": "env_abc123", "async_tools": {"type": "enabled"}}
```